A leasing director at an office landlord keeps her team's deals in Yardi Deal Manager and wants to know how the pipeline looks before a Monday meeting. She would like to ask in plain sentences. The Claude marketplace lists a plugin for this, also called Yardi Deal Manager, whose stated purpose is to "Surface commercial leasing pipeline insights from Yardi Deal Manager." It fits her case because it connects a user's Yardi Deal Manager data to Claude, so that she can interact with that data conversationally. To set it up, she opens the listing at https://claude.com/marketplace/plugins/yardi-deal-manager and uses its "Add to Claude" link, which opens in a new tab. Once her data is connected, she puts her pipeline questions to Claude in conversation.